**Question:** Hi! I'm new to the Claude API. My app fetches a live scoreboard page and I'd like a way to skip any cached copy. Which web fetch version lets me do that?

**Answer:** Use `web_fetch_20260309` or `web_fetch_20260318`. In the beta Messages API, `web_fetch_20260309` is the web fetch tool with a `use_cache` parameter for bypassing cached content, and `web_fetch_20260318` accepts the same parameter. The earlier `web_fetch_20250910` and `web_fetch_20260209` versions lack it.

```json
{
  "type": "web_fetch_20260309",
  "name": "web_fetch",
  "use_cache": false
}
```

A live scoreboard is a rapidly-changing source, which is one of the two cases where `false` is appropriate. The other is when the user explicitly requests fresh content.